Elena blocked her Azure DevOps host in Claude Code's settings on Monday. On Tuesday she typed `/ship`, the command that opens and reviews a pull request, and saw a notice that Claude Code was `about to read` the API. She suspected that her setting had been ignored.

The notice doesn't mean that. When a GitLab, Bitbucket, or Azure DevOps host's name is listed, with no port, in `sandbox.network.deniedDomains`, Claude Code stops its web API calls to that host for `/ship` and `/steward`. The `about to read` notice can still appear, but the call isn't made.

What Elena should verify is the entry itself: the host's name, without a port. She should also remember that the entry stops `/ship`'s commit and push, and that git commands Claude Code runs itself still contact the host.